A new hire on a research software team has Claude Code installed and has been told, "We go through our cloud account." She is looking at the login screen and does not know how to connect.

If the team uses Amazon Bedrock or Google Vertex AI (now called Google Cloud's Agent Platform), Claude Code offers a guided path. She starts it from the terminal:

```
claude
```

At the login prompt, she selects **3rd-party platform**. That choice launches an interactive setup wizard. For authentication, Amazon Bedrock takes an API key or AWS credentials, while Google Cloud's Agent Platform takes GCP credentials, so she should ask her team which ones to use. This wizard route is offered for Amazon Bedrock and Google Vertex AI. Other deployment options, such as Microsoft Foundry and Claude Platform on AWS, have their own setup instructions.